**How an MCP feature can vanish without a visible Deprecated marker**

Suppose a developer's Model Context Protocol SDK is on a revision from before a feature was deprecated, and the next update lands on a revision from after that feature was removed. The developer skips the whole period in which the feature was marked Deprecated. This jump is possible when a Tier 1 SDK (a level in the SEP-1730 tiering system) supports nothing but the newest specification revision. The scenario was described in SEP-2596, the Specification Feature Lifecycle and Deprecation Policy created 2026-04-17.